Mei leads a two-person team adding custom video calls to a real estate agency's Android app for remote home tours. One engineer works on the server and the other on the phone app, and she has to split and order the tasks.

The Android Video SDK overview in the Zoom plugin, a partner-built Claude plugin in Anthropic's knowledge-work-plugins repository, gives a primary implementation path in four steps. First, the backend generates a short-lived Video SDK token using the Video SDK Key/Secret. Second, the Android app initializes the SDK and joins a session by `sessionName` plus token. Third, the app binds SDK events to UI state. Fourth, the app starts and stops media explicitly and cleans up SDK resources on leave.

Step one goes to the server engineer and the other three to the Android engineer, whose join code depends on the token from step one.